During a ten-minute outage of the login service, Kofi's users were sent to sign in again, and it changed nothing. His helpdesk server had treated "couldn't check the token" as "bad token".

An OAuth-protected MCP server should keep those cases apart. If it can't reach the JWKS endpoint (where it downloads the keys) or the introspection endpoint (where it asks about opaque tokens), it should return a `5xx` status. A `401` makes users log in again, which doesn't fix the problem.

The TypeScript and Python examples in the MCP authorization guide return `5xx`. The C# example does so only until it has downloaded the keys once. For a failed introspection, throw from the verifier: in TypeScript, an error that isn't an `OAuthError`; in Python, an exception instead of returning `None`.